**Default plausibility ranges in clinical-note-extract, compared**

A schema for the clinical-note-extract skill (anthropics/healthcare, Anthropic's GitHub repository) can give a numeric field its own `range`. Where it does not, Step 2 (Extract) falls back on default plausibility ranges. They differ from normal ranges in purpose. They are sanity bounds, and a value outside them is almost certainly a unit or transcription error. The skill has such a value flagged rather than dropped.

| group | measure | unit | range |
|---|---|---|---|
| vital signs | heart rate | bpm | [20, 300] |
| vital signs | systolic BP | mmHg | [40, 300] |
| vital signs | diastolic BP | mmHg | [20, 200] |
| vital signs | temperature | °C | [30, 45] |
| vital signs | temperature | °F | [86, 113] |
| vital signs | SpO2 | % | [40, 100] |
| lung function | FEV1 % predicted | % | [5, 150] |
| lung function | FVC % predicted | % | [5, 150] |
| lung function | DLCO % predicted | % | [5, 150] |
| labs | eGFR | mL/min/1.73m² | [1, 200] |
| labs | HbA1c | % | [3, 20] |
| patient | age | years | [0, 130] |
| patient | weight | kg | [0.3, 700] |
| patient | height | cm | [20, 275] |

Temperature is the only measure with two rows, one for each scale. Heart rate and systolic blood pressure share an upper bound of 300, while diastolic pressure stops at 200. All three lung function percentages use the same 5 to 150 bounds. Weight has the only fractional lower bound, 0.3 kg, and age is the only measure whose range starts at zero.